A hobbyist building a recipe app wonders how Claude could get any better at a task if it receives identical instructions on every round. The `/ralph-loop` command of the Ralph Loop plugin for Claude Code answers this in the instructions it gives Claude. It asks Claude to work on the task and explains: "When you try to exit, the Ralph loop will feed the SAME PROMPT back to you for the next iteration."

What changes between rounds is the project itself. The command continues: "You'll see your previous work in files and git history, allowing you to iterate and improve." If the first round leaves the recipe app half built, the second starts from those modified files and the git history. The hobbyist types the prompt once, and the plugin's Stop hook blocks the exit and feeds it back.